Sentry CLI, a Claude marketplace plugin with skills for interacting with Sentry from the command line, shows "Verified" as its developer tier. The marketplace listing explains the label this way: "Verified plugins come from developers whose identity Anthropic has verified." As worded, the statement is about the identity of the plugin's developer.